**Questions and answers about claude-tag-oncall's chart conventions**

*Which figures does the charts reference cover?*
The file `references/charts.md`, part of Anthropic's claude-tag-oncall plugin in anthropics/claude-tag-plugins, fixes three. A time chart accounts for the wall-clock of one thing with an id and ends in a stalled, slowed-down or just-long verdict. A volume graph shows a single metric as a rate over time, marking the threshold and incident window. An ingress/egress graph compares inbound and outbound traffic per boundary and splits the change by source→destination.

*Does it supply data?*
No. It describes shapes, and the data is whatever the session can read.

*Why fix the shapes at all?*
Charts in an incident thread count as evidence rather than decoration, and every incident should get the same readable pictures.

*What happens when it disagrees with the built-in `dataviz` skill?*
For its three shapes, the charts reference wins. `dataviz` keeps control of form and colour for ordinary charts. The skill that loads the reference still decides whether, where and how a figure posts, through rules like `incident-investigate`'s "Only what's important" test.

*How much colour is allowed?*
Normal states are grey and only problems are coloured. Each kind of problem has its own hue, shades of one hue are ruled out, and the maximum is three. Series labels sit at the line ends, and a legend appears on a chart only where that chart's spec asks for one.

*What must the words on and around a chart contain?*
The one-line caption opens with the takeaway, then gives time window and source, and its numbers all reappear in the message text. The title names the finding in plain words with the date, never the metric id. Axis times are absolute, in one named timezone.

*What is kept afterwards?*
The render script and data tables stay beside the PNG, even in a scratch directory, making "re-render to now" cheap.